Two lines in a small Rust program that calls Claude end in the `?` operator: the one that creates the client and the one that awaits the response. Both come before the reply is printed, as below, where `params` holds the request parameters:

```rust
let client = Client::from_env()?;
let message = client.messages().create(params).await?;
println!("{}", message.text());
```

For this to work directly inside `main`, the function is async, carries the `#[tokio::main]` attribute from the Tokio runtime, and declares a result type. In the beta Anthropic Rust SDK for the Claude API, that type is written `anthropic::Result<()>`.